The classic side panel is the version of the Claude in Chrome panel that runs conversations on the user's machine; this browser extension for talking to Claude has more than one panel version. Classic side panel conversations, along with those from scheduled shortcuts (saved prompts that run on a schedule), are returned to Claude Enterprise organizations by the Compliance API local session endpoints with `product_surface` set to `claude_in_chrome`. Capture does not happen while HIPAA readiness is enabled for the organization or while zero data retention (ZDR) is in effect for those sessions.